Why might a newly created Slack channel have no ID in the Claude Tag API (beta, Claude Enterprise organizations only)? IDs belong solely to channels and workspaces that have been set up in Claude Tag. Without one, there is nothing to send when giving Claude access there, and the attach call will not perform the setup. A set-up channel or workspace is thus a prerequisite for attaching a Bundle, the named set of access such as connectors and repositories.